**Overlap problems: Claude tracing partners that fit two criteria at once**

The Claude API and the Anthropic SDK can emit OpenTelemetry traces, which are step-by-step records of Messages API requests, tool uses and Claude Managed Agents sessions. Anthropic's partner platforms for these traces each carry a short description, and three groups can be drawn from the wording.

- **Group E, evaluation is mentioned:** Amazon CloudWatch Omni, Arize AI, Databricks, Langfuse, Splunk.
- **Group C, called a control plane:** Databricks, Snowflake.
- **Group O, called open or open source:** Elastic, Grafana Cloud, Langfuse.

**Problem 1.** Which partner is in both E and C? Databricks, whose description is a unified AI control plane for observability and evaluation. Snowflake is the other control plane, an agentic one with built-in observability and governance, and its description does not mention evaluation.

**Problem 2.** Which partner is in both E and O? Langfuse, an open-source agent observability and evaluation platform. Elastic (observability built on open source) and Grafana Cloud (a fully managed open observability platform) are in O only.

**Problem 3.** Within E, which description also speaks of securing agents? Splunk, which is presented as a way to observe, evaluate and secure agents.

**Problem 4.** Two members of E use the word "unified." One is Databricks. The other is Arize AI, a unified observability and evaluation platform for AI, which is not described as a control plane.

**Problem 5.** Is any partner in both C and O? No. The two groups share no name.

These groups reflect one-line descriptions only. A partner left out of a group has not been shown to lack the capability, so confirm features with the vendor. The destination also does not have to be a partner: any platform that accepts the OpenTelemetry Protocol (OTLP) can receive the traces.